A travel planner's agent asks the host application for hotel prices in two cities, so two requests for the same tool need replies. The developer planned to label each reply with the tool's name, then realized that a name cannot tell the two requests apart.

Claude Managed Agents matches a reply to its request by event ID. When the agent calls a custom tool, meaning one that the application executes, the session records an `agent.custom_tool_use` event with its own session event ID, which looks like `sevt_abc123`. In the Go SDK, where these calls live under `client.Beta`, that ID goes in the `CustomToolUseID` field of `anthropic.BetaManagedAgentsUserCustomToolResultEventParams`:

```go
result := &anthropic.BetaManagedAgentsUserCustomToolResultEventParams{
    CustomToolUseID: "sevt_abc123", // ID of the agent.custom_tool_use event
    Content: []anthropic.BetaManagedAgentsUserCustomToolResultEventParamsContentUnion{{
        OfText: &anthropic.BetaManagedAgentsTextBlockParam{Text: "Lisbon: 3 hotels found."},
    }},
}
```

Each city's prices therefore carry the ID of the event that requested them. The value is then set as `OfUserCustomToolResult` in a `client.Beta.Sessions.Events.Send` call.